**The life of an MCP server in an enterprise, stage by stage**

Anthropic released the Model Context Protocol (MCP) as an open standard for how AI models connect with external data sources and tools. Adding MCP servers to Claude Code brings extra context and functionality into a development environment. Anthropic's guide "Scaling agentic coding across your organization" cautions, however, that not all MCP server integrations meet enterprise security standards. Its recommendations can be arranged along a server's lifetime.

**Before approval.** Conduct a thorough security assessment of data handling, API security, access controls and the vendor's security posture. A standardized evaluation rubric should cover code access, data transmission and third-party dependencies.

**Before production deployment.** Test the new server in an isolated environment, a practice the guide calls integration sandboxing. Watch data flow, API calls and security behavior so that potential risks surface before they reach the main codebase.

**Once approved.** List the server in an internal "app store" of pre-approved MCP servers. Each entry carries its security assessment, approved use cases and implementation guidelines. According to the guide, such a curated marketplace prevents shadow IT adoption while still enabling innovation.

**Every quarter.** Review all approved MCP servers, checking for security updates, vulnerability reports and changes in the vendor's security practices.

**At the end.** The integration lifecycle should include deprecation plans for tools that do not meet evolving security standards.